`legacy/$system` is where the code-modernization plugin for Claude Code expects a system's code to be, with `$system` standing for the system name passed to the command. The path can hold a copy of the code or be a symlink to where the code really lives, which is how a large repository stays put. Nothing is ever copied for the user. The plugin's `modernize-preflight` command states a firm rule for Claude about this path: "Never modify anything under `legacy/$system`."